A production planner has one record from an earlier run of a part: a single total of hours for the batch, with no indication of how much was preparing the machine and how much was cutting. Now the customer wants prices at several other quantities.

The quote-build skill in Anthropic's Claude for Manufacturing plugin carries setup hours and run hours separately at every rung of its hours ladder, the ranked list of where hours come from. A record that gives only a lumped total has an unknown split. The skill says so plainly and never re-amortizes that total across a different quantity. For the quantity-break arithmetic it uses the highest rung that does carry a setup and run split, and it shows the lumped figure beside that result at the quantity it originally came from.